**Q: First time doing this. How do I find the values my OAuth server needs in order to verify Claude Tag's tokens, if I haven't connected it yet?**

A: Start the connection form, copy the values, and back out. On Claude Tag's **Federated agent access** page:

1. In **Authorization servers**, click **Connect an authorization server**.
2. Enter your token endpoint in **Token endpoint**.
3. Enter your server's issuer identifier in **Issuer URL**, or leave it empty if your server requires the token endpoint URL as the audience.
4. From the **Set your authorization server to accept these values** card, copy the **Issuer**, **JWKS URL**, **Audience**, and **Subject prefix** rows.
5. Click **Cancel**.

Canceling is intended, because you register the endpoint only after configuring your server. Connecting needs an organization Owner or an admin with full Claude Tag management permission.